**I assume revoking a Claude API key is permanent, whereas disabling one isn't. Have I got that the right way round?**

You have. In the Claude API's Organization endpoints, Revoke API Key turns a key off for good, and the action can't be undone:

```
POST /v1/organizations/api_keys/{api_key_id}/revoke
```

Disabling works differently. `POST /v1/organizations/api_keys/{api_key_id}/disable` turns a key off only until it's enabled again, which is done with `POST /v1/organizations/api_keys/{api_key_id}/enable`. If there is a chance you'll want the key working later, disable it, since a revoked key can't be brought back.